**Local data directory and user-added extensions**

The user's local data directory is where Claude Desktop on third-party (3P) stores the extensions that a user adds, such as plugins, skills, and local MCP servers. These user-added extensions apply only to that device. A plugin uploaded or a skill created on one computer therefore has no effect on a second computer that the same person uses.